# What stopped working? Matching lost Claude Code features to deleted paths

Each feature below depends on a path under `~/.claude/`. If the feature vanished after a manual cleanup, the named path is the one to check.

**Why can't I resume, continue, or rewind an earlier session?** Those actions rely on `~/.claude/projects/`. Deleting that directory also wipes auto memory for every project.

**Why does the up arrow recall no prompts?** Removing `~/.claude/history.jsonl` ends up-arrow recall, `Ctrl+R` history search, and `!` shell-command completion.

**Why do recalled prompts lack the text I pasted?** That text was in `~/.claude/paste-cache/`.

**Why can't I restore a checkpoint from a past session?** Checkpoint restore uses `~/.claude/file-history/`, which also holds any `.env` copies from removed worktrees.

**Where did my task lists go?** Deleting `~/.claude/tasks/` removes them all, including lists still in use.

**Why is there no earlier copy of `~/.claude.json` to restore?** The earlier copies were in `~/.claude/backups/`.

**Why does an old Remote Control session refer to a missing attachment?** Such sessions refer to attachments by path, and the files were in `~/.claude/uploads/`.

**What happened to the environment variables my hooks saved?** Variables saved for each session through `CLAUDE_ENV_FILE` live in `~/.claude/session-env/`.

**Where is the feedback I hadn't sent?** Feedback and bug-report archives awaiting delivery to your Anthropic account team sit in `~/.claude/feedback-bundles/`, and unsent Claude-drafted feedback sits in `~/.claude/feedback/drafts/`.

**Can I get back a synced skill or plugin that Claude Code removed?** Recovery depends on `~/.claude/skills/.trash/` and `~/.claude/plugins/.trash/`, and deleting them ends that chance.